**Reviewing a one-turn reminder before shipping it**

A reviewer of Claude API agent code can ask three questions about a short-lived reminder. Does it include anything besides text? It must not. Has caching code put `cache_control` on it? The breakpoint has to move to the preceding user turn. Does the author expect it to last until a person types again? A user message holding nothing but `tool_result` blocks already clears it. These are the limits of the turn-scoped system message, written with `clear_at` under beta `mid-conversation-system-clear-at-2026-08-21`:

```json
{"role": "system", "clear_at": "next_user_message", "content": "Check the exit code first."}
```